A cost basis that an estimator can defend has to show the burden rate multiplied by hours, so that rate belongs on the internal cost-basis sheet. Two places are off limits. It never goes on the quote the customer sees, and it is never repeated back in conversation unprompted. Should it need a mention, its name is used and its value is left unsaid. This handling comes from the quote-build skill of Claude for Manufacturing, for which sensitivity concerns storage and audience and does not mean hiding the rate from the skill.